Skipping the search step and calling the needed tool right away is what happened in both printed examples of the Claude Cookbook recipe "Tool search with embeddings" (November 24, 2025), where the configured model is `claude-sonnet-5-5`. Each conversation took two turns: one direct tool call, then the answer, drawn from mock data. The weather run used `get_weather` and the investment run used `calculate_compound_interest`, and neither touched `tool_search`. The Python loop passed this tool list on every request:

```python
tools=TOOL_LIBRARY + [TOOL_SEARCH_DEFINITION],
```